**Building a panel of experts to check Claude's work**

A panel of experts is a set of people you can call for a secondary check on work done with Claude. Anthropic's 2026 study of Claude Academy participants recommended it because lack of subject expertise was the biggest barrier those participants named to discernment, the judging of AI output for accuracy and relevance. The practice has three parts: know whom you would ask for a second read in domains outside your expertise, reach out before you ship, and return the favor when a colleague brings you something in your own field.